**We're on Google Cloud. Do I paste the key's resource name for agent token signing, the way my AWS colleagues paste an ARN? Self-hosted Claude Managed Agents.**

Close, but Google Cloud needs a more specific identifier. Set `agent_identity.kms_key.provider` (`CMA_AGENT_IDENTITY__KMS_KEY__PROVIDER`) to `gcp_kms`, and set `agent_identity.kms_key.key` (`CMA_AGENT_IDENTITY__KMS_KEY__KEY`) to the resource name of one key version. Your colleagues use the provider `aws_kms`, for which the same `key` setting takes the key's ARN.

Those are the two provider values, and `kms_key.key` is required whenever `kms_key.provider` is set. A key management service is an alternative to the PEM options, so drop `key_file` and `key_secret`: the server accepts exactly one signing key location. It also needs `agent_identity.issuer`, the `https://` URL in each token's `iss` claim.